**Q: I asked Claude to restyle a very long deck in Google Slides, and it quit partway with "Exceeded maximum execution time." How do I get big jobs done?**

You hit a limit set by Google: a single extension operation can run for up to six minutes before Google stops it. Claude for Google Workspace (in beta) is subject to that limit in Google Docs, Sheets, and Slides, so a long task can show that message or simply stop partway.

There are two ways forward. Ask Claude to continue, or break the request into smaller steps. For your deck, try ten slides at a time, for example "Restyle slides 1 to 10". In a file with tabs, go one tab at a time. For very large jobs, ask Claude to work in stages.